A QA engineer, Farah, is checking a pull request (PR) to the Anthropic SDK for Java that adds an optional feature and fixes a bug along the way. She switches the feature off and sees that the library still acts differently than before. No new test came with the change, and a search shows the buggy logic also exists in a second file that was left alone.

REVIEW.md in anthropics/anthropic-sdk-java makes each of these an Important finding. A behavior change that still applies with the PR's feature switched off is one. A behavior change with no test that fails before it and passes after is another; a test that passes both ways does not meet that description. The third is a fix made to one copy of logic that exists more than once. Farah files three findings.